# Questions and answers on customizing the employment-legal plugin

These questions concern `/employment-legal:customize`, the skill in Anthropic's anthropics/claude-for-legal repository that edits an employment team's practice profile, meaning the plugin's stored settings.

**Where do I update a contact?** In the people section, which lists HR partners, the people team lead, outside counsel, the escalation chain and the investigation sponsor.

**Which sections cover documents, process and tools?** The handbook section stores the file path, state supplements approach and review cadence. Investigation preferences handle privileged labeling, interview protocol and audience-specific summary templates. Matter workspaces, leave tracker cadence and expansion project paths fall under workflow, and integrations tracks HRIS, Slack and document storage status plus fallbacks.

**What follows from a more cautious risk posture?** For a move from middle to conservative, the skill's example has Claude say: "I'll flag more terminations for escalation, recommend more protective release language, and be stricter on restrictive covenants."

**What if our severance formula changes?** In the skill's example, raising the severance framework from 2 to 4 weeks per year makes `/termination-review` calculate severance from the new baseline.

**Will an edit affect other plugins?** It will if it touches company name, industry, jurisdictions, practice setting or stage. Those go to `~/.claude/plugins/config/claude-for-legal/company-profile.md`, and Claude is to note that all 12 claude-for-legal plugins are affected.

**Can I turn off the citation safeguards?** The skill instructs Claude not to remove the pre-flight citation check, source attribution tags or `[verify]` tags on cited statutes, all of which it terms load-bearing. The `[review]` flag, also load-bearing, is to be adjusted only after Claude has explained the trade-off.